A platform administrator, Tomasz, is adding another team's deployment plugin to the Claude Code marketplace he runs. The plugin's author wrote `"defaultEnabled": true` in the manifest, the `.claude-plugin/plugin.json` file that carries the plugin's metadata. Tomasz wants the opposite value, and his plan was to fork the repository just to edit that one line.

The fork is unnecessary. A marketplace entry, the record that lists a plugin in a marketplace, accepts `defaultEnabled` too, and Claude Code lets the entry's value override the manifest's. Tomasz adds this field to his entry for the plugin:

```json
"defaultEnabled": false
```

His value takes effect whether the entry's `strict` field is `true` or `false`, because `strict` governs only whether the entry may add components to a plugin that has its own `plugin.json`. Plugin authors should expect the same rule from their side: a marketplace entry can override their manifest's `defaultEnabled`.